**Q: Where's the catalog of add-ons in Claude Desktop? Can't find it.**

You're looking for Claude's unified directory, which lists skills, connectors and plugins. The steps are the same in Claude and in Claude Desktop:

1. Open Claude or Claude Desktop.
2. In the left sidebar, click "Customize" or "Plugins."
3. Choose the tab you want to view: Skills, Connectors or Plugins.
4. Open the Discover tab.

When you use Claude on the web, you have one more way in. Go straight to the Customize page at claude.ai/customize, then pick your tab and open Discover from there.